A developer at a language-tutoring company has decided that students should be able to log in with the Claude account they already have. She holds the Admin role in her Claude Console organization, which isn't managed through a cloud provider, and she wants to know what to click first.

The feature is Sign in with Claude, currently in beta. Its setup opens with three steps in the Claude Console:

1. Create an OAuth app.
2. Under **What the app can do**, select "Sign in with Claude for individuals."
3. Accept the terms when prompted.

The second step is the one that chooses this capability for the OAuth app. After these three steps she still has to add redirect URIs, set up client authentication, put a sign-in button on the login page, and test the app. The Claude Platform Docs give the full steps.